# How to Export the Entity Compliance Tracker

The entity-compliance skill, part of the corporate-legal plugin in Anthropic's claude-for-legal repository, tracks filing deadlines by entity and jurisdiction. Its export mode turns that tracker into a flat output for finance, legal ops or an outside registered agent.

**1. Choose a format.**

```
/corporate-legal:entity-compliance --export [--format csv|table]
```

CSV is the default. Passing `--format table` gives a markdown table meant for pasting into a report or a Slack message, and that table shows only the next 90 days of filings.

**2. Expect several rows per entity.** The CSV has one row per filing per jurisdiction, so each jurisdiction × filing type combination gets its own line. The columns are:

```
Entity Name, Entity Type, State of Formation, Formation Date, Status,
Registered Agent, Jurisdiction, Qualification Type, Filing Type, Due Date,
Last Filed, Last Fee, Good Standing Confirmed, Notes
```

**3. Understand the leading single quotes.** To keep a spreadsheet from treating imported text as a formula, the skill instructs Claude to prefix such a cell with a single quote. A cell written as `'=SUM(A1:A10)` appears as the text `=SUM(A1:A10)` and is not executed. The rule covers every cell whose text came from a document, a tool result or a user paste. Column headers that Claude controls and values that Claude computes are treated as safe.

**4. Know the quoting rule.** For CSV, the skill also requires embedded commas, double quotes and newlines to be escaped using RFC 4180 quoting. An entity name such as "Acme Holdings, LLC" contains a comma and falls under this rule.